**Q: Trying to add someone as a smart reports delegate in Claude Enterprise. Name is greyed out, says "Not on Custom roles". Fix?**

Delegates, meaning non-admins allowed to run smart reports for an assigned scope, must be on the **Custom roles** access level. That level is set for each member individually, and anyone who isn't on it shows up greyed out with that label under **Add people**. To fix it:

1. Go to **Organization settings > Members** (claude.ai/admin-settings/members) and change the person's access level to **Custom roles**.
2. Close **Manage access** on the smart reports page and open it again.
3. Search for the person and add them.

After adding them, choose what they can report on, because nothing is saved for them until a scope is set.